**Our customers buy Claude API access through our gateway. Is the default user profile type right for them?** *I was planning to create profiles from Python with no type at all.*

No, the default is the wrong one here. A Claude API user profile represents one end customer, and its `access_type` defaults to `application`, meaning someone who uses your product. A company that buys API access from you needs `passthrough`, which you have to send explicitly. With the Anthropic Python SDK:

```python
client = anthropic.Anthropic()

profile = client.user_profiles.create(
    access_type="passthrough",
    external_user_details={"reference_id": "cust-8f2a1c", "country": "US"},
)

print(profile.id)
```

`reference_id` is your own identifier for the customer, and `country` is the customer's country. The new profile's ID is in `profile.id`. When you do want an `application` profile, drop the `access_type` argument.